**When is it worth placing cache markers myself?**

*Automatic caching handles my Claude chat app well. Why would anyone bother with per-block settings?*

Those per-block settings are explicit cache breakpoints: `cache_control` attached directly to a content block in a Messages API request.

```json
{ "type": "text", "text": "You are a helpful assistant.", "cache_control": { "type": "ephemeral" } }
```

Automatic caching, with its single top-level field, aims at the last cacheable block, which suits a growing conversation. Explicit breakpoints are the better choice in two situations. One is a prompt whose sections change at different frequencies, such as stable instructions followed by context that is refreshed more often. The other is a need for fine-grained control over exactly what gets cached. They are also the method to use on Amazon Bedrock (`bedrock-runtime`).